The endpoint parsed every test payload and returned well-formed answers, so a developer at a ticketing company marked the job finished. A reviewer then asked how the endpoint knows who sent a request, and what happens when it fails.

This endpoint is an AI security server for Inference hooks, the Claude Enterprise-only feature that holds prompts and tool calls for an allow or deny verdict. Matching the request and verdict schemas is part of the build. Two more parts remain.

The first is signature verification of incoming requests, which are signed with the organization's signing secret. **Rotate secret** is an immediate cutover, no request carries both signatures, and requests signed with the previous secret can still arrive briefly.

The second is operational semantics. Sustained failures attributable to the server, including HTTP `413` responses, trip a circuit breaker. The server stops receiving checks, and the **Failure handling** choice applies to every inspected request.